Nurses at a chain of veterinary clinics report booking bugs in Slack, and the two engineers who maintain the scheduling software want Claude to look at the code from those conversations. Their deployment tooling should control which code Claude can see.

A Claude Tag Bundle fits. Wherever the Bundle is attached in Slack, it can give Claude access to GitHub repositories. The engineers don't have to maintain that access by hand, because the Claude Tag API lets their own systems read a Bundle's repositories and replace them. In the Python SDK, the calls are `retrieve` and `update` under `client.beta.organization.claude_tag.bundles.repositories`.

Two conditions apply before they plan around it. The Claude Tag API is in beta, under the beta header `experimental-claude-tag-2026-10-21`, and only Claude Enterprise organizations can use it.